**UI Theme Designer plugin for Claude: it's a single skill for the BTP tool and nothing more, right?**

No, that covers only half of it. The UI Theme Designer plugin in the Claude plugin marketplace bundles two skills. One skill gives how-to and conceptual answers about UI theme designer on BTP. The other answers questions about the SAP Design System and SAP Fiori design tokens. A coding agent using the plugin therefore has a skill for questions about how to do something in UI theme designer on BTP or how its concepts work, and a separate skill for questions about the design system and the Fiori tokens.